List Slack Workspaces supplies the `slws_` ID that the Python SDK's `slack_workspaces.update` needs in the Claude Tag API (beta, Claude Enterprise organizations only). A value changed there reaches each channel in the workspace that has no value of its own. Instructions work differently: whatever a channel sets is added to the workspace's instructions. This update changes the guest policy, the rule for what Claude does around Slack guests, which can end running sessions in inheriting channels:

```python
client = anthropic.Anthropic()

workspace = client.beta.organization.claude_tag.slack_workspaces.update(
    "slws_011CZkZnWa7xPc3uJfZe5LgT",
    settings={"guest_policy": {"type": "restrict"}},
)
```